A technical writer wants Claude Code to read a codebase on her laptop and answer questions without touching anything. So far she has opened every session by typing "please don't change files."

The Claude Code CLI flag `--tools` fits better, because it restricts Claude's built-in tools in a session that runs on the machine where she starts it. It takes three kinds of values: `""` disables all built-in tools, `"default"` gives the default set, and a list such as `"Bash,Edit,Read"` names specific tools.

MCP tools, which come from MCP servers, are not affected by this flag. Denying those takes `--disallowedTools "mcp__*"`. She combines both:

```bash
claude --tools "Read" --disallowedTools "mcp__*"
```

The `EndConversation` tool stays available while any other tool remains, so it is still present in her session beside `Read`.